**How `--load-workers` splits an MCP Inspector run**

With `--load-workers <n>`, the MCP Inspector CLI first makes one connection so that any sign-in completes before a worker starts. It then launches its own command again as `n` child processes, each connecting with stored credentials only. Three settings are divided evenly among them: `--load-concurrency`, `--load-requests` and `--load-rate`. All other settings, including duration, warm-up, scenario and argument rows, reach every worker unchanged.